Marcus maintains a service that sorts incoming library requests into categories using the Claude API. He keeps a spreadsheet where he pastes replies by hand, and it has three jobs: checking whether a category was right, deciding between his old and new wording, and spotting malformed answers. It is always out of date.

Prompt evaluation, which measures a prompt's effectiveness through automated testing, covers all three jobs. It lets a developer test Claude's outputs against expected answers, so each request can be checked against the category a librarian would assign. It lets him compare different versions of the same prompt, which settles the old-versus-new question. It also lets him review outputs for errors.

By moving those checks into automated tests, Marcus replaces the copy-and-paste routine with measurement.